A sports-statistics site recently moved its organization-management scripts off a stored key and onto a login-based token. Members, workspaces and service accounts all work. One leftover job that read a feed of activity now gets turned away, and the developer suspects a stale token.

That job calls the Activity Feed of the Compliance API, which is an exception to the token's reach. An OAuth token with the `org:admin` scope covers nearly all Admin API endpoints of a Claude Console organization, yet not this feed. The Activity Feed takes an Admin API key, the kind beginning `sk-ant-admin`, which an organization admin creates in the Claude Console.

The fix is to give that one job the key through `ANTHROPIC_API_KEY`. It should run in its own environment: if the key is set alongside `ANTHROPIC_AUTH_TOKEN`, the SDKs and the `ant` CLI use the key, and the service account scripts would be rejected.